**`drone`, `scatter`, `gain`, and `step`**

These four fields shape a layer in the `sound` object that a Claude Code mod passes to `$.theme.set` for the Claude Desktop app's Code tab (Claude Code v2.1.329 or later). `drone: true` makes a layer play without a break. `scatter` makes a layer play now and then. `gain` is the layer's loudness, from 0 to 1. `step` is the number of seconds from one note to the next. Two example layers in JavaScript:

```javascript
{ wave: 'brown', drone: true, gain: 0.2 }
{ wave: 'bell', notes: ['C5', 'E5', 'G5'], step: 0.15, gain: 0.3 }
```